**Why dormant entities get flagged for dissolution review**

Dormant entities still carry annual fees, registered agent fees and continuing compliance obligations. For that reason, Anthropic's claude-for-legal entity-compliance skill asks whether each entity with `dormant` status ought to be dissolved. Five years is the threshold for a stronger flag: when a dormant entity's `formation_date` is more than 5 years old, it is named as a dissolution candidate. Where the `formation_date` is absent altogether, the entity is marked as a data gap. These checks belong to the health audit, run with `/corporate-legal:entity-compliance --audit` in the corporate-legal plugin.